Seasonal staff at a ski-resort booking company leave every April. Each of them had a personal store of tool logins that the company's agent used during the winter, and the developer is writing the end-of-season cleanup job in Java.

On Claude Managed Agents, those stores are vaults: containers for MCP server credentials that sessions attach with `.addVaultId(...)`. The Java SDK, where Managed Agents is a beta API under `client.beta()`, archives a vault with one call that takes the vault's ID directly, with no params builder:

```java
client.beta().vaults().archive(vault.id());
```

The argument is the `vlt_`-prefixed ID, such as `vlt_01ABC...`, that `client.beta().vaults().create(...)` returned when the vault was made. If the company saved that ID next to each staff record, the cleanup job can loop over the departing staff and call `archive` once for each stored vault ID.